The `claude-runner-egress` NetworkPolicy is the Kubernetes form of the runner egress rule for Claude Code's self-hosted Agent Proxy, which is in public beta. The rule limits what self-hosted runner pods can reach. It depends on a network plugin that enforces both ingress and egress policies, and that enforcement has to cover IPv6 as well, even in a cluster that assigns pods only IPv4 addresses. To test IPv6 enforcement, add the node's IPv6 addresses to the egress check script. Because policies add up, remove any other policy that allows the runner pods more.